The Claude API's compaction approaches, which all replace older turns with a summary, ask for different code from the developer. Compaction at a token threshold (beta) takes a single parameter added to ordinary requests. Compaction on demand (beta) takes a compaction loop, meaning code that requests the summary and then swaps it into the conversation. A self-built summarizer leaves three pieces to write: the summarization call, the prompt for that call, and the rewrite of the history.